**Q: My Claude API response reports `web_fetch_requests`. Since it's being counted, I take it each request is billed separately?**

A: No. The field `usage.server_tool_use.web_fetch_requests` tells you how many fetches were made, but the web fetch tool, which retrieves webpages and PDFs for Claude, carries no additional charge on the Claude API. What you pay for is tokens: fetched content that becomes part of the conversation context is billed at standard token rates.

```json
{
  "usage": {
    "input_tokens": 25039,
    "output_tokens": 931,
    "cache_read_input_tokens": 0,
    "cache_creation_input_tokens": 0,
    "server_tool_use": {
      "web_fetch_requests": 1
    }
  }
}
```

This response made one fetch and used 25,039 input tokens and 931 output tokens. The cost comes from those token counts, and the `1` adds nothing to it. To keep large pages from driving up tokens, set `max_content_tokens` on the tool.